**Can I name my MCP server "Claude Browser"?**

*I wrote a small browser-automation MCP server and called it "Claude Browser" in my Claude Code config. I figured server names were free-form, but it no longer registers. Why?*

That name is taken. Claude Code 2.1.205 (July 8, 2026) reserved the MCP server name "Claude Browser", alongside "Claude Preview", ahead of a pane rename in Claude Desktop. From that release on, a user-configured MCP server can't register under either of the two names. Switching to "Claude Preview" won't help for the same reason, so pick a different name for your server in its configuration.